A translator closes her laptop lid halfway through a long subtitle job. When the subtitling app's PHP backend connects again, several of the agent's messages are missing from the transcript.

The gap exists because a Claude Managed Agents event stream delivers only events that happen after it opens. Reconnecting mid-session therefore merges two sources in a fixed order: open the stream so that it starts buffering, list the past events, then tail the live stream and drop duplicates.

```php
$streamingClient = new GuzzleHttp\Client(['stream' => true]);
$stream = $client->beta->sessions->events->streamStream(
    $session->id,
    requestOptions: ['transporter' => $streamingClient],
);

$seenEventIds = [];
foreach ($client->beta->sessions->events->list($session->id)->pagingEachItem() as $event) {
    $seenEventIds[$event->id] = true;
}

foreach ($stream as $event) {
    if (isset($seenEventIds[$event->id])) {
        continue;
    }
    $seenEventIds[$event->id] = true;
    // handle the event; break on session.status_idle
    // unless the stop reason is requires_action
}
$stream->close();
```

Paused tool calls still need an allow or deny answer, including one found only in the history.